**I'm reading about the MCP Inspector rewrite and everyone keeps mentioning some shared layer underneath the different front-ends. What is it called, and when is its design supposed to settle?**

That layer is Inspector Core, a new shared-code architecture that provides common MCP and protocol interfaces for all Inspector front-ends: Web, CLI and TUI (terminal UI). Its purpose is to maximize code reuse across the three. The charter of the Inspector V2 Working Group, part of the Model Context Protocol community, calls for the Inspector Core architecture to be finalized by the end of Q1. Finalizing the architecture is its own milestone, and merging Inspector Core to the `v2/main` branch follows later, with an end-of-Q2 target.